The `onboarding` skill of the Claude for Manufacturing plugin, which configures the plugin for a plant, produces six outputs. They are the `## Plant context` memory block, the config profile page, the setup summary, the time configuration report, the gaps list and the connector options table. The gaps list names every item that is still missing, the skills that the missing item affects and how each of those skills degrades without it.